**Custom status line gone with no warning in an organization's Claude Code**

A custom status line can vanish from Claude Code with no message when your organization controls the configuration through managed settings. In that situation your personal `statusLine` entry no longer produces the bar at the bottom of the interface, and only a `statusLine` value inside the managed settings can supply one. The setting that causes this is `allowManagedHooksOnly`, and your administrator is the person who can say whether it covers you.